**`DISABLE_FEEDBACK_COMMAND` in Claude Code**

`DISABLE_FEEDBACK_COMMAND=1` disables `/feedback` reports in Claude Code.

```bash
export DISABLE_FEEDBACK_COMMAND=1
```

Those reports are on by default when Claude Code uses the Claude API. Running `/feedback` sends Anthropic a copy of the conversation history, code included. On Amazon Bedrock, Google Cloud's Agent Platform, Microsoft Foundry and Claude Platform on AWS, `/feedback` reports are off by default.